Every Claude Messages API response body includes an `id` field that holds a message ID beginning with `msg_`. If someone at Anthropic later views the covered content of that request, Access Transparency writes an `anthropic_access` event that carries the identical value. To learn which request the event refers to, read that value from the event's `resource_details` object, in the field `resource_details.id`.